Hannah, an engineering manager, knows that a much-revised document was deleted from her team's Claude Security project. What she cannot tell is which revision was live at that moment: the one from before last week's rewrite, or the one after it.

The deletion event in the Claude Compliance API activity feed can tell her. `GET /v1/compliance/activities` returns `claude_security_knowledge_document_deleted` when a knowledge document is deleted from a scan project. Its `previous_memory_version_id` field holds the version that was current at the time of deletion and links the event to the document's version history. In abridged form:

```json
{
  "type": "claude_security_knowledge_document_deleted",
  "memory_id": "mem_...",
  "previous_memory_version_id": "memver_..."
}
```

The field is optional. It is absent when it could not be confirmed which version was deleted, and in that case the event does not settle Hannah's question.